Picking a model for a managed agent means choosing among five families. Haiku offers `claude-haiku-4-5-20251001` and `claude-haiku-5-5`. Sonnet offers `claude-sonnet-4-6`, `claude-sonnet-5`, `claude-sonnet-5-5` and `claude-sonnet-5-6`. Opus has the most choices: `claude-opus-4-5-20251101`, `claude-opus-4-6`, `claude-opus-4-7`, `claude-opus-4-8`, `claude-opus-5`, `claude-opus-5-5` and `claude-opus-5-6`. Mythos covers `claude-mythos-preview`, `claude-mythos-5`, `claude-mythos-5-1` and `claude-mythos-5-2`, while Fable covers `claude-fable-5`, `claude-fable-5-1` and `claude-fable-5-2`. Together these are the supported models of Claude Managed Agents, a beta feature.